An AI gateway has a customer that makes property-management software. That customer's engineers use Claude internally, and its landlords use Claude through its app. All of this traffic currently arrives under a single customer record, and the gateway developer needs to separate it.

Claude Platform's rules for Enterprise Frontier Safeguards (EFS) call for two user profiles for such a customer, with a record of which is which:

| Traffic | Workspace | User profile |
| --- | --- | --- |
| Internal use | A workspace with EFS on | One that the onboarding steps set up for this use only |
| Their own customers | The workspace without EFS | The other one |

The landlords are treated together as one customer without EFS, so their shared profile stays unmarked. Their requests never go through the workspace with EFS on, where EFS applies to every request.